**Our Claude API latency search finished cleanly and met its target. Does the report really need to cover things we never tested?**

Yes. That list is required however the search ends: plan done, target met, budget or time down to what was held back, or a stop called. The report names three groups:

- Levers not tried.
- Configurations not run, where a configuration is one combination of model, effort and thinking.
- Combinations not crossed, where a combination is a set of changes switched on together.

A bare name isn't enough. Every entry carries two estimates: its expected size, and what it would cost to test on the eval.